Searching the `anthropic` Python package for a ready-made yes-or-no helper, the developer of a film-festival scheduling tool finds nothing to import. The programme director wants a say when the agent pauses before an action, but only during office hours.

For a paused tool call in Claude Managed Agents, the decision comes from code that the developer writes, such as an `approve(event)` function. It can ask a person or apply the developer's own rule, and it should deny when nobody is watching the run.

```python
def approve(event) -> bool:
    if not director_is_online():  # your code
        return False
    return ask_director(event)    # your code

client.beta.sessions.events.send(
    session_id=session.id,
    events=[{
        "type": "user.tool_confirmation",
        "tool_use_id": event.id,
        "result": "allow" if approve(event) else "deny",
    }],
)
```

This runs in the stream loop when an `agent.tool_use` or `agent.mcp_tool_use` event has `evaluated_permission == "ask"`.